Computer use code that ran on Claude Fable 5 can start failing with a 400 error after the model changes to Claude Fable 5.2. This happens on all platforms other than Amazon Bedrock if `tools` still contains an entry of type `computer_20251124`, which the older model allowed alongside its beta header. The replacement to declare for Claude Fable 5.2 is the `computer_toolset_20260801` toolset.